Personal Finance in Claude, the beta feature for asking Claude about bank and card accounts, has users connect an account by signing in to their bank themselves. Anthropic says that Claude doesn't ask for the bank password and doesn't see it. A user can unlink an account at any time. These details come from the announcement dated November 5, 2026.